# Decision Guide: Who Should a Zoom Team Chat Message Come From?

One question opens every Zoom Team Chat integration in the Team Chat get-started guide of the Zoom plugin (`partner-built/zoom-plugin` in Anthropic's `knowledge-work-plugins` GitHub repository): is this a user-type or a bot-type integration? The guide places the choice ahead of app setup, and it warns that a wrong answer leaves the auth, the scopes and the endpoints all mismatched.

**If messages should appear as the user, choose the user type.** This path runs on the Team Chat API. It authenticates through User OAuth with `authorization_code`, and its endpoints belong to the `/v2/chat/users/...` family. Choosing it commits the developer to the following work:

- implementing the OAuth code flow
- calling `POST /v2/chat/users/me/messages` with a bearer token to send a message

**If messages should appear as a bot, choose the bot type.** This path runs on the Chatbot API and involves different work:

- requesting a token from `https://zoom.us/oauth/token` with `grant_type=client_credentials`
- calling `POST /v2/im/chat/messages` to send a message
- adding a webhook endpoint for interactive events

**Checking a design for consistency.** The pieces of a plan should all come from one of the two lists. A design that pairs `grant_type=client_credentials` with `POST /v2/chat/users/me/messages` takes its token from the bot path and its endpoint from the user path. A design that pairs the OAuth code flow with `POST /v2/im/chat/messages` mixes them the other way. In either case, return to the opening question and settle the type before continuing.